**Q: Bumping our Anthropic TypeScript SDK to 0.122.0. We use `client.beta.skills` a lot. What should I check first?**

Check two things, both tied to `client.beta.skills` no longer sending the `skills-2025-10-02` beta header.

The first is deletion. `client.beta.skills.delete()` now deletes a Skill together with all of its versions, so review every place that calls it.

The second is a rename. The beta Messages type `BetaSkill`, which is the container Skill reference, is now `BetaContainerSkill`, so update code that uses the old name.

Both changes also apply in Python SDK 1.2.0, Go SDK 1.68.0, Java SDK 2.59.0, Ruby SDK 1.67.0, and C# SDK 12.44.0.